While Claude sorted invoice files for her in a Cowork session in the Claude Desktop app, an office manager noticed a tool name she didn't recognize, `mcp__workspace__bash`. A colleague who uses Claude Code in a terminal had only ever seen `Bash`.

The name is expected. In a Cowork session in the Claude Desktop app, Claude runs shell commands through Cowork's `mcp__workspace__bash` tool rather than the built-in `Bash` tool. Cowork likewise provides `mcp__workspace__web_fetch` for web fetches.

The distinction matters when someone writes permission rules. Claude Code applies deny rules that name the whole `Bash` or `WebFetch` tool to these Cowork tools as well. Allow rules don't carry over, so an allow rule that her colleague wrote for `Bash` is never applied to `mcp__workspace__bash`.